**Q: Am I right that, in the legal-clinic plugin, some work has to go through the supervisor no matter what I put in the practice-area guide?**

Yes. A review gate determines whether a work product routes to the supervising attorney, and the Review gates table written by `/legal-clinic:build-guide` (from Anthropic's claude-for-legal repository) fixes three of them to the supervisor: substantive client letters, draft filings and court-facing status. The other four, for the intake summary, internal memo, routine client letter and research roadmap, are filled in from the supervisor's choices.

```markdown
| Work product | Gate |
|---|---|
| Intake summary | [gate] |
| Memo (internal) | [gate] |
| Client letter — routine | [gate] |
| Client letter — substantive | supervisor (fixed) |
| Draft filing | supervisor (fixed) |
| Court-facing status | supervisor (fixed) |
| Research roadmap | [gate] |
```